The `tools` array for async tools on the Claude Messages API holds your usual custom tool definitions plus one extra entry, the wait tool. A slow tool keeps the standard `name`, `description` and `input_schema`, and its description can mention that it takes a long time. The API passes `max_wait_seconds` on to Claude, but your own code has to end a wait at that limit. In Python:

```python
tools = [
    {
        "name": "run_tests",
        "description": "Run the test suite of one package. A run takes minutes.",
        "input_schema": {"type": "object", "properties": {"package": {"type": "string"}}, "required": ["package"]},
    },
    {"type": "wait_20261101", "name": "wait", "max_wait_seconds": 600},
]
```